# Checklist: revising a team's Claude Code guide written in early August 2025

A guide written against Claude Code 1.0.69 (August 5, 2025) fell out of date in several places over the following weeks. Review it for these items.

- **Transcript key.** Replace Ctrl+R with Ctrl+O. Version 1.0.113 (September 13, 2025) moved the transcript toggle to Ctrl+O.
- **History search.** Add Ctrl-R as the key for recalling previous commands, as in bash or zsh. This meaning began with 1.0.117 (September 19, 2025).
- **Piped input.** Remove any recipe that pipes input into interactive mode, since 1.0.113 deprecated that usage.
- **@-mentions in commands.** An @-mention refers to an item such as a file by typing `@` before it. Version 1.0.70 (August 7, 2025) allowed these mentions in slash command arguments.
- **Paths with spaces.** Delete warnings that such files cannot be @-mentioned, because 1.0.83 (August 18, 2025) added support for them.
- **Personal configuration files.** Note that 1.0.84 (August 18, 2025) put `~/.claude/*` files among the @-mention suggestions, making agents, output styles and slash commands easier to edit.
- **Todo list.** Add `/todos`, which 1.0.94 (August 27, 2025) introduced to list current todo items.
- **Memory files.** Update the `/memory` entry, because the same release let the command directly edit every imported memory file.
- **Vertex.** Record that 1.0.94 added global endpoints on Vertex, limited to supported models.

Ask readers to run `claude --version`, since a machine needs 1.0.117 or later to include every change listed.